A design-tools lead has a plugin collection that passes its pre-sync check for claude.ai, yet she suspects that something inside one plugin might be dropped. She wants to see the non-fatal notes, grouped by plugin.

Those notes are in `plugin_warnings`, part of the report from Validate Plugin Marketplace Archive (`POST /v1/organizations/plugin_marketplaces/validate_archive` in the Claude API). Each entry has a `name` and a `warnings` array of objects with `error_code` and `message`:

```json
{
  "name": "name",
  "warnings": [
    {
      "error_code": "marketplace_sync_zipball_symlink_dangling",
      "message": "message"
    }
  ]
}
```

`error_code` is a stable identifier for the kind of warning, and more codes may be added. `message` describes the warning, such as what would be left out and why. Warnings never make `valid` false, so she reads this array even after a pass. The endpoint is available to Claude Enterprise organizations only; Claude Platform (Claude Console) organizations and those with HIPAA readiness enabled are excluded.